Configuring an identity provider to mint client assertions (the JWTs that authenticate a Linked billing beta app to `auth.claude.com`) involves an expiry and an audience. For the expiry, choose a brief span no longer than the issuer's maximum lifetime, 1 hour by default, since a captured token works for someone else until then. For the `aud` claim, copy without alteration what the Claude Console's **Client authentication** tab displays after **Save**, the value labeled **Expected audience**.